The claude-for-msft-365-install setup wizard, run as `/claude-for-msft-365-install:setup`, gives specific advice for a first deployment of the Claude Office add-in through the Microsoft 365 Admin Center. On the Users screen, the admin should begin with **Just me** or a pilot group, confirm that the add-in works, and then widen the audience. The user assignment can be changed later without redeploying the add-in.